**Measuring whether combined search actually helps**

Fatima added keyword matching to her Claude-powered code assistant and has been judging it by trying a few questions each morning. Her manager wants numbers.

The Claude Cookbook guide "Enhancing RAG with contextual retrieval" (September 13, 2024) provides the Python function `evaluate_db_advanced(db, original_jsonl_path, k_values=None, db_name="Hybrid Search")`. It evaluates hybrid search, meaning semantic search plus BM25 keyword ranking, with Pass@k, which checks whether the correct "golden" chunk appears in the first k results. When `k_values` is `None`, it uses `[5, 10, 20]`.

The function loads the JSONL evaluation set and builds the Elasticsearch BM25 index from the `ContextualVectorDB` passed as `db`, so Elasticsearch must be running locally. It returns a dict mapping each k to its results and a breakdown of how much came from each retriever.

```python
results = evaluate_db_advanced(
    contextual_db,
    "data/evaluation_set.jsonl",
    k_values=[5, 10, 20],
)
```